An engineer at a game studio inherits a connection between claude.ai and the studio's internal build-status MCP server. A former colleague set it up some time ago. Now the engineer plans a Helm deployment on Kubernetes and wonders whether the existing connection is the current kind.

In Claude Enterprise this connection is an MCP tunnel, and the tunnel's page in claude.ai reveals whether it dates from the research preview. Any one of three signs identifies a research preview tunnel: the page shows a **Beta** badge, it shows **Beta token**, or it has no **Connect tokens** section.

If the studio's tunnel matches any of these, the engineer should read the instructions for upgrading from research preview first, before beginning the Helm setup. That kind of tunnel has its own upgrade procedure.